"You're our IT Support AI that draws on knowledge base data" is the opening line of Anthropic's IT support prompt for retrieval grounding, the technique of basing Claude's responses on a fixed information set. The line assigns Claude a role and ties that role to the knowledge base. The entries are listed next, and a usage rule follows them. In this outline, `...` stands for the entries:

```text
You're our IT Support AI that draws on knowledge base data. Here are entries from your knowledge base:

<kb>
  ...
</kb>

When helping users, always check the knowledge base first.
```